**Design note: an SDK worker in a per-session container for self-hosted Claude Managed Agents**

**Goal.** Run agent tool calls for a self-hosted Claude Managed Agents server with a worker built on an official SDK, using one container for each session.

**Starting code.** The samples in "Run the SDK worker inside the sandbox" are not usable as written, because they read the environment key. That key, `ANTHROPIC_ENVIRONMENT_KEY`, grants access to all sessions in the environment, which is broader than a container serving one session needs. The design withholds it from session containers.

**Credential.** Each container authenticates with the secret attached to its work item. The server limits that secret to the single session. It is stored in a file that no one but the container's user can read, and `ANTHROPIC_WORK_SECRET_FILE` carries the file's path; `ANTHROPIC_WORK_SECRET` is not set. The launcher sends the secret over the container's standard input, and the container saves it before the worker starts.

**SDK version.** The worker is built on the latest SDK version, because tool-call handling depends on it:

| SDK version | Call that needs approval | Call that a policy denies |
| --- | --- | --- |
| Latest | Waits for approval | Never runs |
| Earlier | Runs as soon as it arrives | Runs as soon as it arrives |

**Server address.** `ANTHROPIC_BASE_URL` is set per deployment to an address that the container can reach. The value `http://127.0.0.1:8400` is ruled out for session containers.